# Tokens, audiences and scopes in gateway sign-in for Claude Desktop on 3P

With single sign-on, Claude Desktop on third-party (3P) obtains a token from an OpenID Connect identity provider and presents it to your LLM gateway as the Bearer credential. The `inferenceGatewayOidc` object (since 1.6889.0) describes that provider and is used with `inferenceCredentialKind` set to `interactive`. The object is deprecated in favor of `inferenceIdpOidc` but keeps working.

Each token names its intended recipient in the audience claim, `aud`. The gateway must check this claim. A gateway that skips the check accepts any token from your tenant.

The attribute `bearerTokenType` decides which token is sent, and therefore which audience to expect. In the default mode, `id_token`, the audience is the app registration's `clientId`. The other mode, `access_token`, suits a gateway, proxy or server that validates as an OAuth resource server, and that server must be the token's audience. Access-token mode also needs the server's API scope in `scopes`. With Entra ID the scopes decide the audience, so a scope such as `api://<server-app-id>/.default` is added.

The `scopes` attribute is a space-separated string. Left unset, the browser sign-in requests `openid profile email offline_access`. The two modes treat `offline_access` differently once you set scopes yourself:

- **ID-token mode:** the app does not add `offline_access`. Include it, or users sign in again each time the token expires.
- **Access-token mode:** `appendOfflineAccess`, which defaults to `true`, adds it so that the identity provider returns a refresh token for silent refresh.

The only reason to turn `appendOfflineAccess` off is an authorization server that rejects `offline_access` as an unknown scope. In that case the server's own refresh-token scope goes into `scopes`.